Adoption numbers in Claude Enterprise analytics are diagnostics rather than proofs. A low number tells an admin where to look, not what will be found there, and a single dashboard shape usually has more than one possible cause. One enthusiastic team can produce a high count, while a low count can come from a team that was never properly enabled.